**Reference card: can this request carry `fallbacks`?**

The `fallbacks` field turns on server-side fallback, in which the Claude API reruns a refused request on another model within the same call. Check a request against the four parts of this card.

*1. API and platform.* The feature is in beta on select models and exists only on the Messages API. Two platforms offer it: the Claude API and Claude Models on Google Cloud (Anthropic managed). It is not available in Managed Agents.

*2. Model.* Ten models are listed:

| Family | Versions | Model IDs |
| --- | --- | --- |
| Claude Fable | 5, 5.1, 5.2 | `claude-fable-5`, `claude-fable-5-1`, `claude-fable-5-2` |
| Claude Mythos | 5.1, 5.2 | `claude-mythos-5-1`, `claude-mythos-5-2` |
| Claude Opus | 5, 5.5, 5.6 | `claude-opus-5`, `claude-opus-5-5`, `claude-opus-5-6` |
| Claude Sonnet | 5.5, 5.6 | `claude-sonnet-5-5`, `claude-sonnet-5-6` |

When your model or platform is missing from this card, use client-side fallback, where the SDK performs the retry.

*3. Beta value.* Either `server-side-fallback-2026-07-01` or `server-side-fallback-2026-06-01` satisfies the beta header requirement. Sending it once does not switch the feature on for a whole conversation. The beta and the `fallbacks` field belong on the first request and on each later one.

*4. Conflicting features.* Remove `fallbacks`, or drop the other feature, if the request uses any of these:

- batch processing
- a fallback credit token
- the client-side fallback middleware

A live chat turn to `claude-sonnet-5-6` on the Claude API, sent with the beta and none of those three features, passes all four parts. The same prompt submitted through batch processing fails part 4.